**Why an OAuth revocation may be missing from your compliance feed**

A withdrawn consent to an OAuth app does not always show up in an organization's Claude compliance activity feed. If the app itself, or the organization that registered it, revoked the connection, any record goes only to that registering organization, and there may be none. Revocations that are logged stop the app from obtaining new tokens through the connection and appear in `GET /v1/compliance/activities` as `platform_oauth_connection_revoked`. The opposite event, a member approving the app's request to connect, is `platform_oauth_connection_granted`.